**When I set up Claude Platform on AWS, I picked `us-east-2` so that Claude's inference would stay in the States at the normal rate. Did that do the job?**

No, on both counts. Binding a workspace to a US AWS region doesn't pin where the model runs. To hold inference inside US data centers, you need the US inference geography: send `inference_geo="us"` on each request, or configure it as the workspace's `default_inference_geo`, the value used by requests that leave the parameter out.

The US geography isn't billed at the normal rate either. A 1.1x pricing multiplier applies to it, whereas the Global geography has standard pricing. Check your models before you add the parameter, because only Claude 4.6 and later models accept `inference_geo`, and earlier ones answer with a 400 error.